Fred, the Fireflies AI assistant, works in the background. Because of that, Claude can use the Fireflies connector to run several Fred sessions at once. Claude can also ask follow-up questions within the same session, and it can pick up a session that the user began in the Fred app.